A QA engineer sees that the end-to-end tests run on Linux, macOS and Windows, and wonders how the Mac and Windows runs get outbound network filtering. In the anthropics/claude-agent-sdk-python repository, jobs that call Claude normally use GitHub's firewall runner, and the `test-e2e` job in `test.yml` is a listed exception, recorded with its reason in an exemption table in `.github/scripts/check_workflow_hardening.py`.

On Linux, the job's matrix uses `ubuntu-24.04-firewall`. GitHub offers no such runner for macOS or Windows, so there the tests run through two scripts:

```
.github/scripts/run-e2e-firewalled-macos.sh
.github/scripts/run-e2e-firewalled-windows.ps1
```

With these scripts the tests run as a separate non-administrator user, and the operating system's firewall limits that user's outbound traffic to the Claude API. The repository's CLAUDE.md file says to keep running them that way.